**`claude-opus-4-6` as the minimum model for auto mode workflows**

`claude-opus-4-6` is the oldest model that the anthropics/claude-code repository's `CLAUDE.md` accepts for workflow steps passing `--permission-mode auto` to the Claude Code action. The file says to use `claude-opus-4-6` or a newer model. The reason it gives is that on an older model Claude Code falls back to its default permission mode. Auto permission mode is one of three protections that the repository's GitHub Actions jobs calling Claude are expected to keep.